Under the deprecated scope `org:billing_attribution`, billing lasts only as long as two conditions hold. This applies to Claude Platform Linked billing (beta) customers who approved that scope and no other. First, the customer's connection to your OAuth app must remain in place: billing stops when it ends. Second, operator-only authentication must stay on. Turning it off lets only customers' own access tokens bill, and these customers have none, since the app bills them solely as its operator service account.